**How early to submit work that has a deadline**

Quiz night at a chain of pubs starts Friday at 8 p.m., and a Java scheduler has Claude write the question packs in bulk. Test runs came back in well under an hour, so the developer planned to submit at 6 p.m. on Friday.

That plan relies on the typical case. The job uses the Message Batches API, Claude Platform's way of processing Messages API requests asynchronously at half the standard prices. Most batches complete within 1 hour, but the maximum processing time is 24 hours. A firm deadline should be planned around the 24-hour figure.

Submitting by Thursday afternoon covers the longest case. The scheduler should also avoid a fixed one-hour wait. It can call `client.messages().batches().retrieve(batch.id())` periodically until `processingStatus()` equals `MessageBatch.ProcessingStatus.ENDED`, and then collect the questions.